Every Monday, a platform engineer at a solar installer edits running Kubernetes resources by hand to adjust how Claude reaches the company's panel-monitoring MCP server. She would prefer to know which knobs are officially adjustable and keep them in version control.

What she is looking for is the configuration of her MCP tunnel in Claude Enterprise, which includes two kinds of entries: proxy settings and chart values. The proxy is the part of the tunnel stack that connects to MCP servers and identifies itself to Anthropic with a server certificate. The chart is the Helm chart that deploys the stack on Kubernetes. Claude Platform's "Configuration" reference for these tunnels lists both.

Some proxy behavior is a stated limit: it connects to MCP servers over IPv4 only. Its allowed addresses default to the RFC 1918 private ranges, and she can allow another range.